At a coworking space, the desk-reservation site treats `Sam.Lee+work@example.com` and `samlee@example.com` as one member, because an old cleanup routine strips dots and plus suffixes. The developer plans to reuse it when members log in with their Claude account.

That routine is unsafe for Sign in with Claude (beta). To compare a stored address with the ID token's `email` claim, lowercase only the letters A to Z in both, then require the whole addresses to be identical. Dots and anything after a `+` stay in place. A built-in case function is ruled out because it might change other letters too.

```python
def ascii_lower(address: str) -> str:
    return "".join(chr(ord(c) + 32) if "A" <= c <= "Z" else c for c in address)

def same_address(stored: str, claim: str) -> bool:
    return ascii_lower(stored) == ascii_lower(claim)
```

When this Python check returns `False`, the account doesn't have that member's address, and it is left unchanged.